**Finding the calls covered by the thread data rules**

A developer reading through an agent's code may want to know which Claude API calls carry no zero data retention (ZDR) eligibility, no HIPAA eligibility, and server-side contents that are deleted at most 1 hour after last use. Those terms belong to message threads, a beta feature, and they apply to Messages API requests sent to `/v1/messages` that include the `thread` parameter. Both forms of the parameter qualify, `"type": "create"` on the first turn and `"type": "continue"` on later turns.